**Design Note: Managing Message History in a Claude Tool Loop**

Scope: a Python application using the `anthropic` package with Claude on Google Cloud's Vertex AI, following the pattern taught in the Claude Academy course for that platform.

**The loop.** A single `messages` list holds the conversation, and `run_conversation` extends it until Claude's response no longer asks for a tool. The `if` line is pseudocode, and `run_tools` represents the code that executes the requested functions.

```python
def run_conversation(messages):
    while True:
        response = chat(messages)

        add_assistant_message(messages, response)

        # Pseudo code
        if response isn't asking for a tool:
            break

        tool_result_blocks = run_tools(response)
        add_user_message(messages, tool_result_blocks)

    return messages
```

**Roles.** Claude's response is recorded with the `assistant` role. Tool result blocks, which carry function output back to Claude, are recorded with the `user` role. Both are in the history before the next request is sent.

**What `chat` returns.** The helper gives back the full message from `client.messages.create`, not an extracted string. That keeps all of the information Claude provides available to `add_assistant_message` and `run_tools`, including the parts that are not text.

**One handler shape for three input types.** The loop passes a complete message object to one handler and a list of blocks to the other, while an ordinary typed question is a string. A type check against `Message` covers all three cases:

```python
from anthropic.types import Message

def add_user_message(messages, message):
    user_message = {
        "role": "user",
        "content": message.content if isinstance(message, Message) else message
    }
    messages.append(user_message)
```

A `Message` contributes its `content`, and a string or block list is stored as given. `add_assistant_message` uses the same `"content"` expression with `"role": "assistant"`.